When a Claude API call made with the Anthropic Go SDK comes back with no output, one possible cause is a token limit of zero that your code never meant to send. Required body and query fields go unchecked by the SDK, and a required integer is serialized even at its zero value. The API can accept `0` here, so the mistake may not show up as an error. The field to inspect is `MaxTokens` in `anthropic.MessageNewParams`; give it an explicit value, such as `MaxTokens: 1024`.